**Questions and Answers: Organizations, Linking, and Compliance API Eligibility**

**Can production and staging sit under one parent?**
Yes. One Claude Enterprise parent organization can have many linked organizations, both claude.ai and Claude Console ones.

**What is shared, and what stays separate?**
Linked organizations share identity, SSO (single sign-on), and SCIM. Each retains its own API keys, projects, members, and billing.

**How do I link an Enterprise sandbox to a Console organization for Compliance API testing?**
There are three steps. Your Anthropic representative provisions the Claude Enterprise sandbox organization. You create the Claude Console organization at `platform.claude.com`, using the same email address. The primary owner of the Enterprise organization then signs in to claude.ai, opens Organization and access under **Organization settings**, and joins the two through **Merge organizations**.

**Why can't I find Merge organizations?**
Two prerequisites must both hold: your organization has a parent organization, and it has a verified domain. Even then, the section is hidden in two cases, a hybrid deployment or a parent organization enrolled in Centralized Management. A missing domain verification is fixed through the **Verify your domain(s)** step of SSO setup.

**How do I tell whether a standalone Console organization can enable the Compliance API itself?**
Visit `platform.claude.com/data-controls/compliance`, the Compliance page in Claude Console. The organization is ineligible for self-service enablement if that address returns a page-not-found error or if the page loads with no **Compliance API** section.